Moving a live Linked billing app (Claude Platform OAuth, beta) to a new homepage starts on the **Appearance** tab, where the name is also edited; redirect URIs are on **Settings**. After **Save changes**, the Claude Console shows a dialog box and has saved nothing so far. If it asks you to prove domains, take each in turn by adding its TXT record to DNS, clicking **Check**, and choosing **Next domain** or **Continue** once it reads **Proven**. The click that stores the change and passes it to review is **Save and send**.